After Luminance or Kira has extracted clauses from a category of deal documents, the lawyer needs a record of which tool ran, how many documents it processed and which clause types it looked for. In Anthropic's claude-for-legal repository, the corporate-legal plugin's `ai-tool-handoff` skill captures those three items at the top of a per-category template, then adds headings for `### QA` and `### Results`. The template's title line is `## AI Tool Handoff Summary — [Category]`, and the report is called the AI Tool Handoff Summary.